**Attorney referral guidance in the litigation-legal cold-start-interview skill**

The cold-start-interview skill of the litigation-legal plugin (anthropics/claude-for-legal) adds referral guidance for non-lawyers without regular attorney access. It calls the professional regulator's referral service the fastest starting point for finding a licensed attorney, solicitor, barrister or other authorised legal professional. It names the state bar in the US, the SRA or Bar Standards Board in England & Wales, the Law Society in Scotland, Northern Ireland, Ireland, Canada or Australia, or the equivalent in the user's jurisdiction. The skill notes that many offer free or low-cost initial consultations.